The session picker in Claude Code, opened with `claude --resume` or with `/resume` and no argument, lists saved conversations you can return to. Claude Code stores sessions per project directory. By default the picker shows sessions from the current worktree, including background sessions, which are marked `bg`. It also shows sessions that started elsewhere and added the current directory with `/add-dir`.